**Somebody on my team said the vaults feature in Claude Managed Agents is never ZDR-eligible, and somebody else said it sometimes is. Who has it right?**

The second person is closer. Vaults, the beta feature (header `managed-agents-2026-04-01`) that stores an end user's third-party credentials for use in sessions, have the status "not eligible" for zero data retention (ZDR). There is a single exception: self-hosted Managed Agents under Legacy ZDR. Both parts of that condition have to hold, meaning the deployment is self-hosted and it is under Legacy ZDR. Outside that case, treat vaults as not eligible. Keep in mind as well that Managed Agents sessions are stateful resources, and their transcripts persist until you delete them.